**Setting up Vercel access for Claude Tag**

To let Claude check Vercel deployments, an admin completes a connect form and saves it with the **Connect** button. The form appears after clicking **Add** and choosing **Vercel** from the services offered. If this is the first Vercel credential added there, saving turns it on in all workspaces and channels immediately. These steps take place in **Organization settings > Claude Tag > Claude's connectors**, at `https://claude.ai/admin-settings/claude-tag?access=connectors`.